An HTTP 403 status alone does not tell a caller which documented error occurred when listing Claude Tag Slack channels, since four codes share it. The response body's `error.details.error_code` field separates them: `organization_level_scoped_api_key_required`, `compliance_configuration_restricted`, `claude_tag_writes_not_enabled` or `api_key_scope_missing`. General HTTP errors remain possible in addition to these. The four codes are the ones listed for the Claude API's beta List Slack Channels endpoint, `GET /v1/organizations/claude_tag/slack_channels`.